**A Claude Code cloud session that won't start or lacks an installed tool**

Suppose a Claude Code cloud session never starts, or it does start but something that should have been installed during preparation is missing. Both symptoms are what a setup script failure looks like. The setup script is the script that runs, when configured, as the repository is cloned and prepared, and it counts as failed when its exit status is non-zero. A session that came up despite the failure doesn't have to be abandoned: work can continue there, minus the items that the script didn't manage to install.